Three values get an Android app into a Zoom Video SDK session. One is the session name/topic, another is a display name, and the third is the token that the app fetched from its backend earlier. The join happens after the SDK has been initialized and core listeners registered. This list of inputs comes from the Android Lifecycle Workflow page in the Video SDK skill of the Zoom plugin, a Claude plugin published in Anthropic's knowledge-work-plugins GitHub repository.